After a trade fair, Luis, a coffee importer, has a long conversation with a roaster fresh in his mind. He wants it recorded, but he may have saved this roaster last year and does not want two entries.

In the Bondery plugin for Claude, a personal relationship manager, the remember skill saves a person, a conversation or a note in Bondery. The marketplace listing says it "Searches first so a duplicate never lands," which addresses Luis's worry about a second entry. Two conditions apply. The skill needs Full access. It also replaces important dates as a whole list, so if Luis changes the roaster's dates, the new list takes the place of the old one and should contain every date he wants to keep.